Game masters using a tabletop-campaign assistant play for hours, and every rules lookup adds tool results to the conversation. The developer has begun sketching a function that would summarize old turns by hand whenever the history gets long.

Server-side compaction makes that function unnecessary: the Claude API compacts the conversation based on an input-token trigger. It is a beta feature, and on the tool runner of the `anthropic` Python SDK 1.x it takes two arguments:

```python
runner = client.beta.messages.tool_runner(
    ...,
    betas=["compact-2026-01-12"],
    context_management={"edits": [{"type": "compact_20260112", "trigger": {"type": "input_tokens", "value": 100_000}}]},
)
```

`betas` carries the flag `compact-2026-01-12`, while the edit's type is spelled `compact_20260112`. The trigger `value` must be at least 50,000, the API minimum. If the assistant's own loop rebuilds `messages`, it has to append the full `message.content`, compaction blocks included.